**Small team, nobody wants to maintain browser automation. Can Claude still get information from the web?**

Yes, if the job is reading or finding rather than acting. The web fetch tool and the web search tool are server tools, meaning the Claude API runs them for you and you have no browser to operate. They're the lighter choices for reading pages you can point Claude to and for finding sources on the web.

The browser use tool (`browser_toolset_20260801`) works differently: it's a client toolset, so your application must run the browser and execute each call. That effort is worth taking on when the task means acting on webpages or when pages build their content with JavaScript.